Smart reports, the Claude Enterprise feature that analyzes a sample of a team's transcripts to show its work in Claude, come with a stated purpose and a stated limit. Anthropic says that they help admins understand adoption and inform investment planning. It also says that they aren't for evaluating individual performance or for making employment decisions. Both statements appeared in its article of October 28, 2026.